**Q: I run our Google Workspace and normally reach for service accounts. A colleague says to just do the OAuth sign-in for Claude Tag. Which one should I pick?**

Your colleague's route is the fastest. With Google sign-in (OAuth), an admin signs in with a Google account that has access to the content Claude needs, using the **Google Drive**, **Google Calendar**, or **Gmail** entry in the **Add a connector** dialog. That account should be a dedicated one, not the admin's own.

Choose a GCP service-account key, added through the **Custom connector** entry, in either of two cases: you want Claude to have a dedicated non-human identity in Google with auditable access, or you need domain-wide delegation across your Workspace. If neither case applies to you, Google sign-in gets Drive, Calendar, or Gmail connected to Claude Tag sooner.